`nodeLocalCache` is the `gke.dns` value for GKE clusters that run NodeLocal DNSCache, set in the `cma-values.yaml` (with `platform: gke`) of self-hosted Claude Managed Agents. It needs a companion value, `kubeDnsUpstreamIP`:

```yaml
gke: {dns: nodeLocalCache, kubeDnsUpstreamIP: <address>}
```

Print the address with this command:

```bash
kubectl -n kube-system get svc kube-dns-upstream -o jsonpath='{.spec.clusterIP}'
```

Clusters on Cloud DNS for GKE, which Autopilot clusters use, set `gke: {dns: cloudDns}` instead.